Before any improvement to a Claude prompt can be measured, there has to be a starting version to compare against. A basic first attempt is enough, because its job is to act as the baseline for testing and refinement. Nobody can tell how effective that first attempt is until it has been scored objectively. Producing this baseline is the opening stage of a prompt evaluation workflow, the step named Draft a Prompt in Claude Academy's Building with the Claude API course.